While reviewing a pull request, Adaeze notices that her teammate's code logs `id` from the reply to a record removal on Anthropic's API. The same reply holds a second field with an identical value, and the two developers disagree over which one to keep.

Adaeze should ask for `user_profile_id`. In the `DeletedUserProfile` object that the Claude API returns from Delete User Profile (`DELETE /v1/user_profiles/{user_profile_id}`), the `user_profile_id` field is the identifier of the deleted user profile and begins with `uprof_`. The `id` field is deprecated. It always has the same value as `user_profile_id`, so switching changes nothing in the logs, but it moves the code off the deprecated field. The fix is to read `user_profile_id` wherever the teammate read `id`.